**Design note: recording which model served a Claude Fable 5.2 request**

**Context.** Our Python service calls Claude Fable 5.2 on the Claude API with server-side refusal fallbacks, a beta feature. After a policy decline, the API runs the same request on a fallback model without a second call from us. We need logs that attribute each answer, and its cost, to the right model.

**Request and detection**, using the Anthropic Python SDK:

```python
import anthropic

client = anthropic.Anthropic()

response = client.beta.messages.create(
    model="claude-fable-5-2",
    max_tokens=16000,
    betas=["server-side-fallback-2026-07-01"],
    fallbacks=[{"model": "claude-opus-4-8"}],
    messages=[{"role": "user", "content": "..."}],
)

fallback_ran = any(
    entry.type == "fallback_message" for entry in response.usage.iterations or []
)
if fallback_ran and response.stop_reason != "refusal":
    print(f"Served by {response.model}")
```

**Why usage iterations.** We rely on `fallback_message` entries in `response.usage.iterations` rather than on `fallback` content blocks. The entries also cover sticky turns, where the fallback model serves the response and no such block appears.

**Why the second condition.** A fallback having run does not prove that it answered, because it may refuse as well. We log `response.model` as the serving model only when `stop_reason` is something other than `"refusal"`.

**Cost attribution.** A decline that happens mid-stream is charged at normal rates. The rescue is priced at the fallback model's own rates, which in this configuration means those of `claude-opus-4-8`. The API handles cache repricing automatically, so our service does not have to request it.